**Q: Is there a "safe list" of Claude API speedups that can't backfire? We're a tiny team with no test set.**

No such list exists, because every latency lever carries some risk. A change to the agent loop can move seconds either way, a display setting can delay the first text, and caching's gain can be too small to see.

A change counts as a win only after an eval shows that quality held and a measurement shows that the wait fell on your workload. Since you have no eval yet, this command builds one:

```
/claude-api build-eval
```

Until then, treat changes as proposals and label timings "quality not checked".